An internal spreadsheet of last year's sales is what Finance first sends the developer of a tile manufacturer's color-matching tools. It doesn't fit the Enterprise Frontier Safeguards (EFS, in beta) application she is filling in for Anthropic, which asks for at least one publicly available figure with its source. Revenue, valuation, funding raised or number of employees all qualify, so a published headcount is enough.

She sends two more requests:

- **Legal:** the legal name and addresses; the registration country, number and date; and the majority owner, with any record of ownership.
- **Product:** whether people outside the company use a product built on Claude, whether they can prompt the model, and a link to that product with a short description.

The manufacturer's retailers do use one of her tools, so Product has a link and description to provide.